**Leaving Claude Code's transcript view and checking the renderer**

When a shortcut does nothing in Claude Code's transcript viewer, the active renderer may be the cause, since several of the viewer's keys depend on whether fullscreen or classic rendering is in use. To find out which one is running, enter `/tui` without an argument. To get out of the viewer, press `Esc`, `q` or `Ctrl+C`; different keys can be assigned through the `transcript:exit` action. The key that toggles the viewer in the first place is `Ctrl+O`.